**Our architecture review asks for the release status of each feature we depend on. What do I write down for Claude prompt caching?**

Write two lines, because the status depends on which API you use it through. On the Messages API, prompt caching is Available. On Managed Agents, it is in Beta. Model coverage doesn't separate the two: both entries list all models. If your service only makes Messages API calls and opts in with `cache_control`, "Available" is the accurate label. If it also runs Managed Agents sessions, where caching is always on, that part should be marked "Beta." The Managed Agents entry applies to the Claude API, Claude Platform on AWS, and Claude Models on Google Cloud (Anthropic managed).